Continuing a conversation after another model has taken over a refused Claude API request involves two steps: reading what the response holds, then sending the right content back on the following turn. Claude Platform specifies both. The response contents are defined with streaming and without streaming, and rules cover what goes back in the next request. When the takeover was requested through the `fallbacks` field, these details come under server-side fallback responses.